**A finance lead wants a worst-case number**

A university department runs course-catalog cleanup jobs as Claude Managed Agents sessions in its Default Workspace. The finance lead asks for a guarantee that a misbehaving job cannot drain the account.

Claude Platform has backstops for this. A Managed Agents session budget is a hard dollar stop on a session; its amount is given in cents, so "500" means $5. A workspace spend limit is the final backstop on the whole workspace.

The department's setup hits an exception. On the Default Workspace, the workspace spend limit can miss some usage, Managed Agents sessions being one example. The organization's spend limit covers that usage, so it is the one to rely on here alongside session budgets.

These controls cap damage and do not lower per-task cost. The budget control that saves money is the task budget (beta, not on every current model), which Claude sees and paces itself against.